**Q: I ran `claude plugin validate` on my Claude Code mod and got lines starting with "hooks:" and "calls:". What am I looking at?**

They summarize what static analysis found in your hooks module, the mod's entry file. Here is an example:

```text
  ❯ ./register.js hooks: session.start, tool.call, command.run{command=tally}, ui.render{component=Spinner}
  ❯ ./register.js calls: $.command.register, $.ui.invalidate
```

`hooks:` names each event the module hooks, with its filter in braces, so `command.run{command=tally}` is a hook that runs only for `/tally`. `calls:` names the mods API methods that the module calls through `$`. Read the `hooks:` lines carefully: if an event you meant to handle is absent there, Claude Code won't call that hook either. Claude Code v2.1.287 or later is needed for mods.